**Q: Where's the button to start a memory import in Claude? I was told to look under Capabilities.**

That location belongs to the legacy memory experience, which a small number of Team and Enterprise organizations still use. In Claude's new memory experience, go to **Settings > Your Claude**, or **Settings > Memory** in the older Settings layout, and select "Start import." The import flow then shows two things: the recommended prompt to give your current AI service so it lists your memories, and a text box for pasting the results. Memory imports are experimental and are available on Free, Pro, Max, Ultra, Team, and Enterprise plans on the web and Claude Desktop.